Between two meetings, a managing director has a minute to learn how much is wrong with the slides his team plans to send. He wants numbers before details.

The Deck Check Report template serves that reader with its opening Summary section. The template belongs to the ib-check-deck skill in the Pitch Agent plugin of Anthropic's anthropics/financial-services repository. The Summary gives the total number of issues and then a count for each of three severity levels:

```markdown
## Summary
- Total issues: X
- Critical: X (number mismatches, factual errors)
- Important: X (narrative-data alignment, language)
- Minor: X (formatting)
```

Each `X` stands for a count, and the words in parentheses say what kind of issue the line covers. From these four lines the director sees the size of the job and how it divides by severity, and the itemized findings follow below the Summary.